# Runbook: the scheduled enforcement sweep for Claude Platform user profiles

This job detects when Anthropic opens or ends an enforcement action (a restriction or a ban) on any of the user profiles we created for our end customers. It runs at regular intervals because Anthropic sends no webhook events for these changes.

## Access

Run the job with credentials for the organization that created the profiles, specifically the ones used to create them. Lookups of a single profile need the `uprof_` ID that was stored at creation.

## Each run

1. List user profiles with `enforcement_status[]=restricted` and `enforcement_status[]=banned`.
2. Continue requesting pages until `next_page` is `null`. An empty page, or one with fewer profiles than `limit`, can appear before the end of the list and is not a stop signal.
3. For every profile, compare `enforcement_status` (the summary value) and `enforcement_actions` (the open actions) with the previous run.
4. Save the actions that were read. An action leaves `enforcement_actions` when it ends, so our saved copy is the history.

## When a profile disappears from the list

There are two explanations: it now shows no open action, or it was deleted. Don't record it as cleared on absence alone. To check that one profile, call `GET /v1/user_profiles/{id}`.

## Known limits

On Claude Platform on AWS, the enforcement fields don't always report actions, so a quiet sweep there proves less.

The sweep isn't the only place to see these fields. Profiles returned by create, retrieve, and update calls include `enforcement_status` and `enforcement_actions` too.